The idle limit defines how long a self-hosted Claude Managed Agents session (beta) stays idle before its worker runs the final memory sync. It defaults to 60 seconds and can be changed; the end of the session triggers the final sync as well. When idleness begins, an SDK worker immediately uploads changed files, without downloading or deleting anything. With no tool calls, nothing more syncs until the final sync, so new memories in the store don't reach the idle session. After the final sync, the worker removes the store directories it created.